`allowed_domains` restricts Claude's web search tool to results from the listed domains, which suits an app that relies on a set of trusted sites. Its counterpart, `blocked_domains`, does the reverse and keeps the listed domains out of results, as in `["untrustedsource.com"]`. A Messages API request can include only one of the two fields; the API answers with a 400 error if both are present.

```json
{
  "type": "web_search_20250305",
  "name": "web_search",
  "allowed_domains": ["example.com", "trusteddomain.org"]
}
```